**Adaptive thinking does not always produce a thinking block**

Adaptive thinking (`thinking.type` set to `"adaptive"`) lets a Claude model such as Claude Sonnet 4.6 think when the request calls for it. Extended thinking, the budget-based mode, thinks at the start of each assistant turn. Code written for extended thinking may expect a thinking block in every Messages API response, and it needs updating. Checking each block's type works either way, as in this Python SDK loop over a `client.messages.create` result:

```python
for block in response.content:
    if block.type == "text":
        print(block.text)
```